**Q: I rerun my notebook constantly while tinkering with a Claude RAG agent. How do I stop it from trying to create the Pinecone index every single time?**

Check the existing index names first and create the index only when yours is missing. The Claude Cookbook tutorial "Claude RAG agents with LangChain v1" (March 14, 2024, Python, `pinecone-client` 3.1.0) used this guard:

```python
from pinecone import Pinecone, ServerlessSpec

pc = Pinecone(api_key="<YOUR_PINECONE_API_KEY>")
spec = ServerlessSpec(cloud="aws", region="us-west-2")
vec = embed.embed_documents(["ello"])

index_name = "claude-3-rag"
if index_name not in pc.list_indexes().names():
    pc.create_index(
        index_name,
        dimension=len(vec[0]),
        metric="dotproduct",
        spec=spec,
    )
```

Here `embed` is a LangChain `VoyageEmbeddings` object for the `voyage-2` model, and `len(vec[0])` gives its dimensionality of 1024. On a first run "claude-3-rag" shouldn't exist, so it is created. On later runs the name is in the list and creation is skipped.